Drafts from Jason AI SDR can be reviewed from Claude, where a Reply.io user may approve, reject or regenerate them. Managing playbooks, offers and knowledge bases is part of the same Jason AI SDR support. These abilities are provided by a Claude marketplace plugin named Reply.io MCP for Claude, which the user signs in to with a Reply account.